**Measure, fix one thing, measure again**

Suppose a gateway both moves `role: "system"` messages and deletes `tools`, and each habit breaks preserved `thinking` blocks on the Claude API. Repairing the first, re-measuring, then repairing the second and re-measuring yields a separate result for each change and lets either be rolled back alone. A combined patch offers neither attribution nor independent reversal. The practice is called one cause per diff.